The `/draft-offer` skill in Anthropic's HR plugin, which drafts offer letters for new hires, includes location among the details it requests from the user. It phrases the question as "Where will they be based?" and gives its reason in parentheses: "affects comp and benefits". In other words, the skill treats the new hire's base as relevant to both compensation and benefits.